`sk-ant-api03-...` is the prefix of a regular Claude API key. That key authenticates calls to Claude models on the Claude API, and it does not authenticate calls to `/v1/compliance/*`, the Compliance API's paths. For those, use a Compliance Access Key (`sk-ant-api01-...`) or an Admin API key (`sk-ant-admin01-...`). On Claude Models on Google Cloud (Anthropic managed) and Claude Platform on AWS, use the platform's credentials instead of a key.